**A developer's cost is absent from the team total in the Claude apps gateway**

Suppose an admin adds up the `cents` field for each `billing_group` value in the Claude apps gateway's audit log, and one developer's usage isn't included in their group's sum. Troubleshooting begins with the audit events themselves. Filter to that person's `spend.metered` events, keep only those with no `billing_group` field, and look in each for a second field, `billing_group_ignored`. Whether it is there decides the next step. This per-group logging works only when gateway replicas and developer machines run Claude Code v2.1.327 or later.